**`extraKnownMarketplaces` as the place to find a project's marketplace**

`extraKnownMarketplaces` is the Claude Code setting that declares which plugin marketplaces should exist. In a project's `.claude/settings.json`, it is where you look up the source of the marketplace behind a plugin that the project enables. This matters when that marketplace isn't on your machine yet, because you have to add the marketplace before you install the plugin. Asking the project's maintainer is the other way to get the marketplace's source.